**Q: How is a "good" model defined in Anthropic's DCF skill? Is there some checklist it aims at?**

There is. The dcf-model skill in the anthropics/financial-services repository has a quality rubric of six criteria that every discounted cash flow (DCF) model must maximize for:

1. Realistic revenue and margin assumptions based on historical performance.
2. An appropriate cost of capital calculation with proper CAPM (capital asset pricing model) methodology.
3. Comprehensive sensitivity analysis that shows valuation ranges.
4. A clear terminal value calculation with supporting rationale.
5. A professional model structure that enables scenario analysis.
6. Transparent documentation of all key assumptions.